A quality manager at a machine shop has just been handed a bad part. She wants one workflow that carries her from this discovery to a documented fix she can show the customer, without assembling separate tools herself.

The `inspection-to-capa` skill does this. It is part of the Claude for Manufacturing plugin in the GitHub repository anthropics/claude-plugins-official, where it is Chain 2. It links two member skills in order: `ncr-writeup` → `root-cause-capa`. An NCR is a nonconformance report, and a CAPA is the corrective action that follows it.

The skill runs the quality chain end to end and describes its path as going from "we found a bad part" to "we fixed the reason, and we can prove it." It ends on the 8D, the eight-discipline corrective-action report, together with the redacted customer pack.